**Model aliases and the variables behind them in Claude Code**

Claude Code has short model aliases, such as `opus`, `sonnet` and `haiku`, and each alias resolves to a concrete model ID. Pinning an alias means choosing that ID yourself with an environment variable:

| Alias | Variable that pins its model ID |
| :- | :- |
| `opus` | `ANTHROPIC_DEFAULT_OPUS_MODEL` |
| `sonnet` | `ANTHROPIC_DEFAULT_SONNET_MODEL` |
| `haiku` | `ANTHROPIC_DEFAULT_HAIKU_MODEL` |

All three pins reach beyond their own alias. `opusplan` draws on two of them and switches according to Plan Mode: while Plan Mode is active it uses the ID in `ANTHROPIC_DEFAULT_OPUS_MODEL`, and when Plan Mode is not active it uses the ID in `ANTHROPIC_DEFAULT_SONNET_MODEL`. The Haiku pin has a second job as well, because Claude Code uses the model in `ANTHROPIC_DEFAULT_HAIKU_MODEL` for background functionality. Another variable, `ANTHROPIC_SMALL_FAST_MODEL`, names the Haiku-class model for background tasks, but it is deprecated.

Two similarly named variables answer a different question. They do not define what an alias points to. `ANTHROPIC_MODEL` gives the name of the model setting to use. `ANTHROPIC_DEFAULT_MODEL` sets the model that new sessions start on by default, and it requires Claude Code v2.1.236 or later.

The names are easy to confuse, so look for a model family in the middle. `ANTHROPIC_DEFAULT_SONNET_MODEL` contains one and therefore concerns the `sonnet` alias. `ANTHROPIC_DEFAULT_MODEL` contains none and concerns the starting model of a new session.

Any of these variables can be exported in a shell, where it lasts for that terminal session, or placed under the `env` key of a `settings.json` file, where it applies every time `claude` runs.